# Forecasting token usage for a move from Claude Haiku 4.5 to Claude Sonnet 4.6

A team that runs long conversations on Claude Haiku 4.5 through the Claude API wants to estimate usage after an upgrade to Claude Sonnet 4.6. The upgrade also changes the thinking mode, and the forecast should treat four items separately.

**The baseline.** Claude Haiku 4.5 has one thinking mode, extended thinking, in which `thinking.type` is `"enabled"` and `budget_tokens` sets the depth. Claude Opus 4.5, a deprecated model, is limited in the same way. Requests to either model keep `budget_tokens` until the application reaches a model with adaptive thinking, so current figures describe budgeted thinking.

**A recurring change in input.** Claude Haiku 4.5 strips the thinking blocks of earlier turns. Claude 4.6 and later models keep those blocks in the context and bill them as input. A multi-turn conversation on Claude Sonnet 4.6 thus carries input that the Haiku baseline never included.

**A transitional cache miss.** Thinking settings belong to the cached prompt. When a request trades `budget_tokens` for `thinking.type` `"adaptive"` and `output_config.effort`, the first call with those settings misses the prompt cache. This is normal behavior.

**A quantity to measure.** With adaptive thinking, Claude Sonnet 4.6 thinks when the request calls for it, so the old budget is no basis for the estimate. Before moving traffic, run a sample of real requests and read `usage.output_tokens_details.thinking_tokens` in the responses. Set those counts beside the earlier extended thinking results, and compare answer quality and latency in the same way.